List Academy Enrollments is a beta endpoint in the organization part of the Claude API. It uses the HTTP method GET, and its path is `/v1/organizations/academy/enrollments`:

```
GET /v1/organizations/academy/enrollments
```

The call lists the Academy Enrollments of the organization's members. An Academy Enrollment shows how one member is progressing in one Claude Academy course.